Typed prompts and Claude's answers can reach more places than the stored log files when Claude Desktop on third-party (3P) exports to an OpenTelemetry Collector. All exporters in the collector's logs pipeline get that content, including ones that were there before a file or S3 exporter was added. Records from the app name the user who produced them, and the text of prompts and answers is added once content capture is switched on through the `otlpContentCapture` key.